# Review: query rules for a Claude Code telemetry dashboard

A teammate proposed these rules for a dashboard built on Claude Code's OpenTelemetry export:

```text
A. Commits per model: join commits to claude_code.cost.usage on session.id
B. Request count: count every api_request event
C. Retries exhausted: claude_code.api_error where attempt = 11
D. Total input tokens, cache included: the "input" type of claude_code.token.usage
```

**A.** The join key is right, but the rule lacks a filter. Restrict the cost side (or the token side, if you join on tokens) to rows where `query_source` is `"main"`. Otherwise auxiliary and subagent requests credit commits to a model that didn't make them. Label the panel as approximate, because one session can span multiple models.

**B.** On v2.1.349 and later, this count includes background model validation, quota, and API key checks. To exclude them, drop events whose `query_source` is `"model_validation"`, `"quota_check"`, or `"verify_api_key"`. The same filter applies to a count of active users.

**C.** The value 11 is only the default upper bound: `attempt` is at most one more than the effective retry limit when a transient error exhausts retries. That limit varies, since `CLAUDE_CODE_MAX_RETRIES` defaults to 10 with a cap of 15, and `CLAUDE_CODE_RETRY_WATCHDOG` brings a higher default with no cap. The rule also misses exhausted requests with lower values, because `attempt` restarts at `1` whenever the request is re-issued after a streaming failure.

**D.** Add the `"cacheRead"` and `"cacheCreation"` types to `"input"`. Alternatively, sum `input_tokens`, `cache_read_tokens`, and `cache_creation_tokens` from the `claude_code.llm_request` span or `api_request` event, or read `gen_ai.usage.input_tokens` from that span on v2.1.331 or later.